`oss-review` is a skill in the `ip-legal` (IP Counsel) plugin, published in Anthropic's GitHub repository anthropics/claude-for-legal. It runs an open source license compliance check on one of three inputs: a dependency list, a single library, or outbound code. The skill is meant for reviewing a manifest, an SBOM (software bill of materials) or a repo for copyleft obligations and license compatibility. It also applies when someone asks whether a library can ship, or when a team is preparing code to be open-sourced.